# The unified directory in Claude

Claude can be customized with three kinds of add-ons: skills, connectors and plugins. Skills are additions that Claude can use automatically when they are relevant, connectors link Claude to outside services, and plugins bring skills and commands with them. The unified directory gathers all three in one place, so a person can find and install whatever customizes Claude without moving between separate menus. On Team and Enterprise plans it has a second role: skills and plugins published to the organization show up there as well.

## Reaching the directory

The directory is opened from Claude or Claude Desktop. In the left sidebar, click "Customize" or "Plugins." People working on the web can instead go straight to the Customize page at claude.ai/customize. From there, pick one of three tabs (Skills, Connectors or Plugins) and open the Discover tab.

## What the Connectors tab holds

The Connectors tab is the catalog of services that Claude can be connected to. It is the same catalog of services, now presented in the unified view. Clicking "Connect" on a service begins the authentication flow for it.

## What the Plugins tab holds

Under Customize > Plugins, the Discover tab lists the plugins that are available to you. If your organization has distributed plugins through a marketplace, those plugins are part of this list too.